**Does my Python download code need a signing step so that audio made in Claude's code execution sandbox comes out with provenance metadata?**

It doesn't, because the Claude API signs the file for you. When Claude produces an image, video, or audio file in the code execution sandbox, that file carries C2PA Content Credentials, a cryptographically signed manifest embedded in its metadata. Two conditions apply: the format must be supported for signing (MP3, WAV, FLAC, and M4A are among the supported audio formats), and you must download the file through the Files API. Your requests and response handling stay as they are, so an ordinary download with the Python SDK is enough:

```python
file_metadata = client.files.retrieve_metadata(file_id)
file_content = client.files.download(file_id)
file_content.write_to_file(file_metadata.filename)
```

Here `file_id` comes from the code execution tool result.